**I'm writing error handling for the call that lists skills. If I get a 400, how can I tell what went wrong?**

Read `error.details.error_code` in the response body. The Claude API's beta List Skills endpoint (`GET /v1/skills`) has two specific codes that can appear in that field:

- `claude_code_key_creator_not_member`, with HTTP status 400
- `organization_on_hold`, also with HTTP status 400

Since both share the same status, the status alone cannot separate them, so your handler should branch on the code string. These two are not the only possible failures. Like any method of the Claude API, List Skills can also return the general HTTP errors, so keep a fallback branch for those.